**Questions and answers: permissions and tool replies in Managed Agents (PHP SDK)**

*What is an `ask`?* In Claude Managed Agents, whose session calls sit under `$client->beta` in PHP, a tool call carries an evaluated permission. The value `ask` means the call is paused until your code decides. On `agent.tool_use` and `agent.mcp_tool_use` events you read it as `$event->evaluatedPermission` and reply with a tool confirmation whose result is `allow` or `deny`. When nobody is watching the run, answer `deny`.

*My process restarted. Do old paused calls still need an answer?* Yes. Any `ask` in the session's history that has neither a confirmation nor a result is still waiting, and the reconnecting client must allow or deny it just as it would a live one.

*How do I see that history without a stream?* Poll it. Every event has a type and an ID:

```php
foreach ($client->beta->sessions->events->list($session->id)->pagingEachItem() as $event) {
    echo "{$event->type}: {$event->id}\n";
}
```

*May I run a custom tool as soon as `agent.custom_tool_use` arrives?* No. A custom tool is one that your own code executes, and the event's `evaluated_permission` must be inspected first. An `ask` has to be confirmed before the tool runs. A `deny` gets nothing: the tool is not run and the call is not answered.

*How does the output get back to the agent?* Once the permission check has passed and the tool has run, send a `user.custom_tool_result` event whose `customToolUseID` is the ID of the `agent.custom_tool_use` event:

```php
$client->beta->sessions->events->send(
    $session->id,
    events: [
        [
            'type' => 'user.custom_tool_result',
            'customToolUseID' => $event->id,
            'content' => [['type' => 'text', 'text' => 'All 42 tests passed.']],
        ],
    ],
);
```